**"Image to CAD": an example workflow**

"Image to CAD" is an example application that illustrates a workflow, meaning a predetermined series of calls to Claude aimed at one specific problem. Users drag and drop an image of a metal part into the app, and the app creates a STEP file from it. STEP is an industry standard format for 3D models. The input is an image of the part and the output is the 3D model file.